An `injection_location` of `{"header": true}`, supplied when an `environment_variable` vault credential is created in Claude Managed Agents (beta), produces a credential whose secret replaces its sandbox placeholder only in request header values. The `body` field was left out of the object, so it resolves to `false`. This is the narrower configuration. Most services take an API key from a header, while payloads are often built from content the agent is handling, which makes the body the broader exposure surface.

```json
{"injection_location": {"header": true}}
```